**Q: How do I keep Claude Code's hands off `.env` and my lockfile?**

Write a `PreToolUse` hook, which runs before a tool call, and match it to `Edit|Write`. The hook's script compares the target file path with a list of protected patterns, such as `.env`, `package-lock.json` and `.git/`. On a match, it writes a message to stderr and exits with code 2:

```bash
echo "Blocked: $FILE_PATH matches protected pattern '$pattern'" >&2
exit 2
```

Exit code 2 blocks the edit before it runs. Claude Code passes the message to Claude as feedback, so Claude can adjust its approach.

This isn't full protection. The hook stops only the `Edit` and `Write` tools, and Claude can still change those files with shell commands.